The identity token file, the federation profile, and `ANTHROPIC_PROFILE` are the job-side parts of running the Anthropic Terraform provider on the Claude API through Workload Identity Federation. The job saves the workload's identity token to a file. A federation profile is saved as `configs/<name>.json` in the configuration directory, and `ANTHROPIC_PROFILE` is set to `<name>`. All of this depends on a service account, a federation issuer, and a federation rule that were set up earlier.

```bash
# selects configs/deploy.json in the configuration directory
export ANTHROPIC_PROFILE=deploy
```